**Q: If I add Contenta Converter to Claude, do my pictures get processed on my own machine or somewhere remote?**

They are processed on your machine. Contenta Converter is a plugin listed in the Claude marketplace, and it lets an AI agent operate Contenta Converter on your Windows PC. The listing marks the Contenta Converter component as "Runs on your computer" and says of the plugin that it "Runs locally on your files." In practice, the agent directs image work on the Windows computer where your files are kept. Windows is the platform that the listing names.